Safety data kept in a bucket currently generates no access record on Claude Platform. A platform team that builds a report from Access Transparency records for its Enterprise Frontier Safeguards (EFS) customers therefore has nothing to include for this category of data. The affected data is the customers' Sealed Safety Data, which lacks an Access Transparency record because of that bucket limit.